# Questions and Answers: Relying on an AI Model's Knowledge

*These answers follow Claude Academy's AI Capabilities and Limitations course.*

**Does an AI model look things up when I ask a question?**
Not by default. Real-time browsing is absent unless a tool provides it, and the model has no lived experience to draw on. Its knowledge is limited to what it encountered during training.

**How can I tell whether it knows my subject?**
Reframe the question. Instead of asking whether the AI knows something, ask how well-represented the subject was in what the model read.

**What goes wrong when knowledge is the weak point?**
The course lists four characteristic failures. Staleness and uneven coverage are the first two. The third is inherited bias about what is "default" or "normal." The fourth is source amnesia, meaning that the model is unable to attribute where a piece of its knowledge came from.

**If I paste in a document, does the model now "know" it?**
The course uses a different term for that. Knowledge refers to what was absorbed in training. Your prompt, your documents and the running conversation fall under Working Memory, which is what the model is paying attention to right now. Working Memory has limits of its own, and the course says that its edge is the hardest among the four properties it covers.

**How does this affect which work I give to an AI model?**
In the course's 4D framework, uneven knowledge is core to Delegation. A sense of where the model is well-stocked and where it is thin tells you when to hand a task over, when to provide the context yourself, and when to look somewhere else.